**Q: Our product page is basically a feature list. How would the `content-creation` skill in Anthropic's marketing plugin have us rewrite it?**

For landing pages and product pages, the skill says to lead with benefits rather than features. Copy should use "you" language that speaks to the reader directly, and jargon should be kept to a minimum unless the audience expects it. Every section should answer "so what?" from the reader's perspective.

The skill also advises reducing friction in three ways: fewer form fields, clear next steps, and trust signals placed near calls to action (CTAs).